An investment committee chair has five minutes before a meeting and needs the verdict on a currency carry idea first, with the numbers underneath in case someone asks.

The output format of `/analyze-fx-carry`, a command in the partner-built LSEG Financial Analytics Plugin (GitHub repository anthropics/financial-services), is ordered that way. It tells Claude to lead the report with the carry-to-vol ratio, which is annualized carry divided by ATM (at-the-money) implied volatility, together with an overall assessment in one of three grades: attractive, moderate or unattractive. Detailed supporting data follows in tables. It covers spot and forward pricing, the carry term structure across tenors, a vol surface snapshot and historical context. The chair can read the ratio and grade at the top, then turn to a table when a question comes up.